**Handover note: what survives a key interruption in our Claude workspace**

You're taking over our Claude Platform workspace, which Anthropic encrypts with a customer-managed key (CMEK) that we hold in Azure Key Vault. We got CMEK through Enterprise Frontier Safeguards, which is in beta. This note covers what we get back after the key is interrupted and what we don't.

**Key Vault can't be reached.** Requests might keep working for up to an hour, and then requests to the workspace fail. Your task is to restore access to Key Vault.
- *Preserved:* everything already stored is unchanged.
- *Locked for a while:* from the time the key stops working until Key Vault is reachable again, Anthropic can't decrypt the data the key protects.
- *Lost:* any record Anthropic couldn't encrypt during the outage. Those records aren't kept, so they won't appear afterward.

**Someone revoked or disabled the key.** Re-enable it, or restore Anthropic's access to it.
- *Preserved:* revoking or disabling the key doesn't delete data.
- *Locked for a while:* once the key has stopped working, protected data can't be decrypted by Anthropic until you take one of those two actions.
- *Not replayed:* requests that failed in the gap aren't retried. Check our own logs and resend the ones we need.
- *Not paused:* retention periods continue to count down while the key is off, so a long gap uses up retention time.

**Someone deleted the key.** This differs from the two cases above because a deletion can't be undone. If a colleague wants to cut off Anthropic's access and may want it back later, disabling the key is the action that can be reversed.